# Worked example: a fast mode coding session on Claude Opus 5.6

A coding assistant on Claude Models on Google Cloud (Anthropic managed) loads a 300,000-token codebase and answers two questions a minute apart, writing 2,000 tokens each time. The small question tokens are ignored here. The assistant uses fast mode, which delivers up to 2.5x higher output tokens per second at a premium price.

**Starting rates.** Fast mode on Claude Opus 5.6 costs $8 input and $40 output per million tokens (MTok), and that price applies on this platform. The 300,000-token prompt does not change it, because fast mode prices cover the full context window, including requests over 200k input tokens. For comparison, Opus 5.5 is also $8/$40, Opus 5 is $10/$50 (research preview), and Claude Fable 5.2 and Mythos 5.2 are $16/$80.

**Cache rates.** Prompt caching multipliers are applied on top of the fast price. A 5-minute write is 1.25x and a 1-hour write is 2x. A read ranges from 0.025x to 0.1x by model and has the same duration as the write before it. Opus 5.6 reads at 0.05x, which is $0.20/MTok at its standard $4 input price.

| Item | Rate | Cost |
| --- | --- | --- |
| Request 1: 5-minute write | $8 × 1.25 = $10/MTok | $3.00 |
| Request 2: cache read | $8 × 0.05 = $0.40/MTok | $0.12 |
| Output, 4,000 tokens | $40/MTok | $0.16 |
| **Total** | | **$3.28** |

US-only inference would add its 1.1x multiplier on top, for about $3.61.

**Limits of the example.** These figures do not carry over to Claude Models on Google Cloud (Google managed), where Google Cloud sets the Opus 5.6 fast mode price. The session also cannot run as a fast mode batch, since the Batch API does not offer fast mode.